Dissolving Step 4 into Step 3 in the Claude Code Migration Kit is an edit to the installed `.claude/settings.json`, made at the gate, the point where the human signs off between phases. The edit removes the typecheck denies so that the translation loop may run the typechecker. If settings.json was never installed, there is nothing to edit, and the dissolve silently proceeds with no guardrails at all. One early run did exactly that from end to end, and the README's instruction is "Install first, then dissolve."